# Decision guide: which Claude Agent SDK for Python setting fits the need?

Find the need, then note the release that introduced the matching control. Releases before 0.1.0 carried the name Claude Code SDK, and their options type `ClaudeCodeOptions` was renamed `ClaudeAgentOptions` in 0.1.0.

| Need | Use | Added in |
|---|---|---|
| Try two approaches from one point in a conversation | `fork_session` | 0.1.0 |
| Choose which filesystem settings load | `setting_sources` | 0.1.0 |
| Load a local Claude Code plugin | `plugins` | 0.1.5 |
| Pass the `--settings` flag | `settings` | 0.0.18 |
| Pass the `--add-dir` flag | `add_dirs` | 0.0.19 |
| Bypass the Claude Code version check | `CLAUDE_AGENT_SDK_SKIP_VERSION_CHECK` | 0.1.4 |

**Forking** applies when resuming a session. The `fork_session` option branches the conversation so that different approaches share the same starting point.

**Settings control** suits CI/CD, testing and production deployments, where isolation matters. `setting_sources` selects among the locations `["user", "project", "local"]`. It is a different option from `settings`, which was added for the `--settings` flag.

**Plugins** are the choice when custom commands and capabilities are defined in a plugin directory. The `plugins` field of `ClaudeAgentOptions` uses the `SdkPluginConfig` type, which supports loading local plugins by path.

**Skipping the version check** is done with an environment variable, not an options field. Setting it turns off the minimum version validation that runs when the SDK connects to Claude Code. Choose it only when Claude Code 2.0.0 or higher is already installed, as some functionality may otherwise break.